**User profiles in promptable offerings**

Promptable offerings follow a per-customer rule for user profiles under Enterprise Frontier Safeguards (EFS). Each end customer, meaning each of your own customers to whom you offer EFS, gets a single user profile, and its ID is sent on each request. The count becomes two for an end customer that serves Claude to its own customers. A shared user profile, one that covers multiple end customers, must not be used for a promptable offering's traffic.